Kenji copied a colleague's mod that decorates the background of the Desktop app's Code tab, but his Claude Code is v2.1.320 and the colleague wrote the mod for a newer build.

`$.theme.set`, the call that sets a backdrop behind the conversation, exists from v2.1.319, but its fields were shaped differently before v2.1.323. On those earlier versions, a mod writes `id` where newer code has `scene`, both in the call and in `e.props`. The `overrideColorScheme` option moves inside `backdrop` and is named `colorScheme`.

```javascript
// v2.1.323 or later
await $.theme.set({ backdrop: { scene: 'night-sky' }, overrideColorScheme: 'dark' })

// Before v2.1.323
await $.theme.set({ backdrop: { id: 'night-sky', colorScheme: 'dark' } })
```

Kenji also edits the `ui.render` hook for the `Backdrop` render site so that it compares `e.props.id` rather than `e.props.scene`.